A platform engineer wants to see which tools run during Claude sessions and is puzzled that the audit feed shows only entries such as sign-ins and seat assignments. Claude for Government has two separate log streams, and the engineer is reading the other one. The Compliance API carries administrative audit events, which a scheduled job pulls over HTTP. Per-session tool and telemetry events come from the OpenTelemetry export from the Claude applications, which delivers them to a collector that you specify.

To get session activity, the engineer configures **Telemetry endpoint** on the Config page. The Compliance API job can keep running unchanged for role changes, key creations and similar administrative activity, because the two streams carry different events.